Within Anthropic's financial-services repository, Task 3 of the initiating-coverage skill tells Claude to identify 5-10 peer companies for its comparable companies analysis. The template list gives examples of the kinds of peer: direct competitors, an adjacent player, a company with a similar business model and a regional competitor. Claude is also instructed to document the rationale for each peer selected.